A recycling company runs its route-planning link to Claude on a Kubernetes cluster at headquarters and on a plain host at a depot. Both containers have been rebuilt to trust the decrypting gateway, and each site must be told to use them.

An MCP tunnel in Claude Enterprise pins images built for a forward proxy by digest. On Helm, the engineer sets `repository` and `digest` in `values.yaml`, inside the existing `gateway` and `tunnel` keys:

```yaml
gateway:
  image:
    repository: registry.example.corp/tunnel-gateway
    digest: <digest>
tunnel:
  client:
    image:
      repository: registry.example.corp/tunnel-client
      digest: <digest>
```

On Docker Compose, two variables in `.env` do the job, each as `<repository>@<digest>`:

```bash
PROXY_IMAGE=registry.example.corp/tunnel-gateway@<digest>
TUNNEL_CLIENT_IMAGE=registry.example.corp/tunnel-client@<digest>
```

`gateway.image` and `PROXY_IMAGE` both mean `tunnel-gateway`. Each `<digest>` belongs to the image that she built, and she sets only the entries for images that she built.